**What `text` blocks do and don't contain**

`text` blocks in a Claude Opus 5.6 agentic coding response carry the model's plan and most of its short progress updates. They don't carry updates that run longer than a sentence or two. The Claude API delivers those as progress-update `thinking` blocks, and by default such blocks are empty. An application that renders `text` blocks alone will show the plan and the brief notes, while the lengthier updates never appear.